**Q: How many HTTPS tunnels can srt-proxy keep open, and what happens to one that never completes its handshake?**

Anthropic's `srt-proxy`, the standalone proxy of the Sandbox Runtime, allows 256 TLS-terminated tunnels at once. A tunnel here is the connection a client opens with CONNECT, whose TLS the proxy terminates itself. Past 256, the proxy answers 503 before the 200 that would accept the CONNECT, and the refusal carries `X-Deny-Reason: too_many_tunnels`.

The handshake has a deadline of its own. A tunnel must finish its TLS handshake within 10 seconds of the CONNECT. If it does not, the proxy closes the tunnel and frees its slot.